Priya has already built a simple Model Context Protocol (MCP) server that hands tools to a language model. It works, but she keeps hearing colleagues mention servers that ask the client for model calls, report how far along a job is, or stay confined to chosen folders. She wants to see how those exchanges actually travel between the two sides.

The Claude Academy course "Model Context Protocol: Advanced topics" fits her gap. It goes beyond MCP basics and covers three features: sampling, notifications, and roots. Sampling lets a server request language model calls through a connected client. Notifications are messages distinct from request-result pairs. Roots grant a server access to specific directories. The course includes interactive walkthroughs of each protocol flow, so Priya can follow the sequence of messages for all three features.